**Does an AWS-only shop need any kind of Anthropic login to give its customers zero data retention on Bedrock?**

Yes, it needs an Anthropic organization. A company that reaches Claude solely through Amazon Bedrock might never have had one. In that case, your admin goes to the Verification Portal at https://portal.anthropic.com, creates a free account, and selects **Company or organization**.

Order matters here: the account should exist before anyone requests access to zero data retention (ZDR) in AWS. The organization has a further job later on, because it's where you create the user profiles for your end customers.